How often a piece of content changes tells a developer where to put it in a Claude API request. Something that is new on each turn goes at the end, past the final `cache_control` breakpoint. Session-specific material follows the global prefix and gets cached for that session. Fixed material sits at the front, ahead of every breakpoint. Sorting inputs this way is the step of prompt caching design called classifying by stability.